**Decision guide: where to look for data about Claude use in your organization**

Start from the question being asked, then check which Claude product the organization manages.

*"How are our people using Claude?"* This is product analytics, and Anthropic has two separate APIs for it. An organization that uses the Claude Platform turns to the Claude Code Analytics API. A Claude Enterprise organization turns to the Claude Enterprise Analytics API, which covers engagement, adoption, and cost organization-wide across chat, projects, Claude Code, and further Claude products. That second API takes an Analytics API key made in claude.ai. The two APIs do not share a key type, and their keys are created in different places by different roles.

*"How many tokens did we use, and what did they cost?"* Choose the Usage and Cost Analytics API. It serves both kinds of organization, Claude Console and Claude Enterprise. Enterprise teams may notice four cost and usage report endpoints under `/v1/organizations/analytics/`: `usage_report`, `cost_report`, `user_usage_report`, and `user_cost_report`. Those four are legacy. They are still supported, but a new integration should be built on the Usage and Cost Analytics API. The legacy label applies to those endpoints only and not to the rest of the Claude Enterprise Analytics API.

*"Can I just look at adoption without writing code?"* Open the Analytics dashboard in claude.ai, at claude.ai/analytics/activity, which shows engagement and adoption data inside the product.

*"Who did what, and what was said?"* Individual user actions, raw activity events, and conversation content are governance and auditing matters. They belong to the Compliance API.